**Keeping the charge on your own organization**

Ordinary billing, where the calling organization pays for its request, needs no extra setting in the beta Messages API. Leave out the optional `billing_policy` body parameter and the charge goes to your organization. If you prefer to state it explicitly, send `"bill_to": "self"`, which is the default and produces an identical result.

```json
{"type": "billing_policy", "bill_to": "self"}
```